The `session` object that sits beside `data` in a Compliance API remote transcript response describes the cloud session, but three of its values are fixed at `null` on this endpoint. An excerpt:

```json
{
  "user": {
    "id": "user_01WxYzAbCdEfGhJkMnPqRsTu",
    "email_address": null
  },
  "started_by_user": null,
  "claude_project_id": null
}
```

Claude Enterprise reviewers get `user.email_address`, `started_by_user`, and `claude_project_id` from the remote session list endpoint, `/v1/compliance/apps/sessions/remote`. The object's `scheduled_task_id` needs no second lookup, because both endpoints report the same value for it.